**When do the Cyber Defender Program Requirements take effect, and was there an earlier version I missed?**

You haven't missed one. Version 1.0 was the initial version of the Anthropic Cyber Defender Program Requirements, with an effective date of November 16, 2026. These requirements apply to organizations approved to offer managed services or constrained products through the Cyber Verification Program. Anthropic may update them as provided in Section 9(b) of the Anthropic Cyber Defender Partner Addendum, and each version states its own effective date. Unless the notice of an update says otherwise, a prior version continues to apply to a Program Offering during any transition period provided under Section 9(b).